After creating a Claude Platform workspace with Enterprise Frontier Safeguards (EFS), an Organization Admin verifies the setup by looking for one of two values: **My organization (approved user profiles only)** or **My organization**. To find them, go to the Workspaces page of the Claude Console, open the side panel for that workspace, and read the entry labeled **Case review by**.